There is no single Go call that both claims and runs one piece of work for a self-hosted Claude Managed Agents environment; the SDK has no `RunOne`. Claiming belongs to the work poller, which advances with `poller.Next()`. Execution is a second call made per item, fed with the item's ID, environment ID, session ID and secret plus the environment key. That second call is `worker.HandleItem`.

```go
worker.HandleItem(ctx, environments.HandleItemOptions{
	WorkID: item.ID, EnvironmentID: item.EnvironmentID,
	SessionID: item.Data.ID, EnvironmentKey: environmentKey,
	WorkSecret: item.Secret,
})
```